The Anthropic webinar "How the Claude Code team does code review," scheduled for November 18, 2026, states its problem in one line: "When agents write the code, pull requests pile up faster than anyone can read them." A pull request is a proposed code change submitted for review before merging. In this framing, once agents are the authors, proposed changes arrive more quickly than reviewers can get through them.